Three is the highest number of pods or hosts that should run the tunnel stack for one Claude Enterprise MCP tunnel, added up over every cluster and host. For example, two pods in a cluster and one separate host already make three. The spare place matters because a change can add one more. The underlying limit is 4 tunnel clients at a time, and above it a client that connected successfully can be turned away when it reconnects later.